Anthropic's prompt caching announcement, about caching frequently used context between Claude API calls, gave results for many-shot prompting and for multi-turn conversation. With many-shot prompting on a 10,000-token prompt, time to first token went from 1.6s to 1.1s (-31%) and cost fell 86%. With a 10-turn conversation that had a long system prompt, time to first token went from about 10s to about 2.5s (-75%) and cost fell 53%.